**Q: My QuickDesign image edits keep wandering away from the person in my reference photo, even though I spell out her hair, makeup and jewelry in the prompt. What am I doing wrong?**

The detailed description is a likely cause. Claude's `quickdesign` skill says that re-describing a person, wardrobe or product already shown in a reference image competes with the visual anchor and causes drift. In its account, `nano-banana-2` already sees those details, and repeating them tells the model to paint from the prose. Use the reference labels (`@Image1` and `@Image2` for the reference photos) and describe only what is new, as in the skill's example:

```
Edit @Image1: change pose to iPhone mirror selfie. Add a white ribbed
tank top + oversized baggy jeans. Sneakers matching @Image2 visible at
the bottom of the frame. Keep face, hair, makeup, jewelry, and
lighting unchanged from @Image1.
```